After resetting an engineer's laptop, a desktop support lead at a game studio finds zip files of coding conversations in a hidden folder. She wants them gone, and she'd prefer that the studio's machines stop producing them.

These files are feedback reports from Code sessions in Claude Desktop on third-party (3P). In version 20.3155.0 or later, a user creates one with **Send feedback** or `/feedback`, and Claude Code saves the user's words and the session's transcript in `~/.claude/feedback-bundles/`. A reset leaves the reports in place, so she has to remove them separately. Claude Code's own cleanup can delete older reports, but that doesn't replace checking the folder. Reports from sessions over SSH are on the remote host.

To turn off these reports, she sets `disableNonessentialTelemetry` to `true`.